**Q: MCP governance amendments get a 30-day comment window, right?**

That figure belongs to an option that was rejected. SEP-2085, created on 2025-12-05 to define succession and amendment procedures for the Model Context Protocol, considered longer comment periods such as 30 days and judged them excessive for a project whose Core Maintainers already hold regular bi-weekly meetings. It set a minimum of five days before voting instead. The 30 days you may be remembering is a succession deadline: if no Lead Maintainers remain, the Core Maintainers have 30 days to appoint a successor. The SEP has Final status and does not reflect subsequent changes.